Running on Claude Mythos Preview, a chemistry literature-review tool accumulates very long threads. Its developer wants earlier papers distilled into a summary, with the newest exchanges carried forward exactly, and is weighing whether to route traffic through a cloud provider. The fitting feature is keep-tail compaction, a beta of the Messages API, and for this model the platform decides the matter. Only the Claude API lists Claude Mythos Preview as supported. Amazon Bedrock, Amazon Bedrock (bedrock-runtime), Claude Platform on AWS, Claude Models on Google Cloud (Google managed) and both Microsoft Foundry listings support the feature but do not list that model. On the Claude API, the Python compaction request looks like this:

```python
summary = client.beta.messages.create(
    model="claude-mythos-preview",
    max_tokens=16000,
    betas=["compact-2026-09-04"],
    messages=older,  # only the turns to summarize
    compaction={"type": "summarize"},
)
```